**What's the recipe for a dry run of Linked billing before any paying client touches it?**

Play the customer yourself. Linked billing is in beta on the Claude API, and a dry run needs three things:

1. A second Claude organization that you own, acting as the test customer. Because it's separate from your app's organization, you can check which one pays.
2. Direct payment to Anthropic from that organization, either by invoiced billing or with credit that can pay for these requests.
3. A test user who holds the Admin or Billing role in that organization, with their Claude email address on your app's **Test users** list.

The test user approves your app, and you then bill requests and confirm that the test organization pays.